**`BetaManagedAgentsMemoryPrefix`**

`BetaManagedAgentsMemoryPrefix`, with `type: "memory_prefix"`, is a directory marker returned by List Memories, the beta Claude API endpoint for listing a memory store. It appears in place of the memories that lie below the requested `depth` and represents one or more memories whose paths start with its `path`. The marker is not a stored object and has no ID, though each one counts toward the page `limit`.

```json
{
  "type": "memory_prefix",
  "path": "/projects/foo/"
}
```